A recipe-planning app keeps all of its agent's memories in one store on Amazon Bedrock. Aiko, its developer, downloads every entry and then throws away those that are not under the notes folder. The script works but fetches far more than she needs.

The beta List Memories endpoint of the Claude API on Amazon Bedrock can filter on the server. Its optional `path_prefix` query parameter returns only memories whose path starts with the given prefix:

```
GET /anthropic/v1/memory_stores/{memory_store_id}/memories?path_prefix=/notes/
```

When Aiko leaves `path_prefix` out, she gets the whole store, which is what her script was doing before. One warning applies: the prefix becomes part of the request URL, so she must not put secrets or personally identifiable information in it.